**Q: At which points should a person step in when Claude is working a desktop? I'd like a rule for where to put approval prompts.**

The recommended precaution for Claude's computer use tool names two categories. First, ask a human to confirm any decision that might have meaningful real-world consequences. Second, ask for confirmation on any task that requires affirmative consent. Accepting cookies, completing a financial transaction and agreeing to terms of service are all examples. So if Claude reaches a "Place order" button or an "I agree" checkbox, a person should approve before the click happens. Your application runs every call from `computer_toolset_20260801` itself, which lets it hold an action such as `left_click` until someone has signed off.